Imagine a field that arrives as a boolean in one reply and as a string in the next, or vanishes altogether, even though the prompt spells out the format with care. The program that reads those replies from Claude can break at the following step. Inconsistent types, missing fields, invalid JSON and other schema violations are the cases for specifying a schema that Claude's responses follow, the Claude Platform feature named structured outputs.